At the end of each term, a music school's job relabels its Claude projects by instrument. It quits at the first "too many requests" or "service unavailable" response, and someone finishes the work by hand.

Both failures can be retried on Claude Platform's Admin API for project tags (beta, header `ce-project-tags-2026-10-09`), each in its own way.

For a `429`, read the `retry-after` response header, pause for that many seconds, and then send the request again.

For a `503`, send the request again. One subtlety concerns `POST` requests: the error doesn't prove that nothing happened, since the change might already be in place. Repeating it is still fine, because a repeat leaves the same result.

With these two branches added, the job can carry on through the batch instead of stopping.